**Opus, Sonnet and Haiku coverage for on-demand compaction, version by version**

Support for on-demand compaction depends on two things together: the exact Claude model version and the platform that serves it. The feature is a Messages API beta, enabled with the `compact-2026-09-04` header, in which Claude condenses a conversation into a signed summary block when the application asks for one.

Three partner platforms can be read as a single column because their model lists match: Claude Models on Google Cloud (Anthropic managed), Claude Models on Google Cloud (Google managed), and Microsoft Foundry (hosted on Anthropic). Microsoft Foundry (hosted on Azure) needs a column of its own. Every "Beta" entry means beta support through the Messages API.

| Model | Both Google Cloud variants and Foundry (hosted on Anthropic) | Foundry (hosted on Azure) |
| --- | --- | --- |
| Claude Opus 5.6 | Beta | Not listed |
| Claude Opus 5.5 | Beta | Beta |
| Claude Opus 5 | Beta | Beta |
| Claude Opus 4.8 | Beta | Beta |
| Claude Opus 4.7 | Beta | Not listed |
| Claude Opus 4.6 | Beta | Not listed |
| Claude Sonnet 5.6 | Beta | Beta |
| Claude Sonnet 5.5 | Beta | Beta |
| Claude Sonnet 5 | Beta | Beta |
| Claude Sonnet 4.6 | Beta | Not listed |
| Claude Haiku 5.5 | Beta | Beta |

The first column holds six Opus versions, four Sonnet versions and one Haiku version. Those three platforms also support Claude Fable and Claude Mythos versions that this table omits. The second column is complete as shown: its seven models, three Opus, three Sonnet and Claude Haiku 5.5, are everything Azure-hosted Foundry supports for the feature.

A higher version number does not predict support. On Azure hosting Claude Opus 4.8 is supported while Claude Opus 5.6 is not listed, so look up the exact row for the model you deploy.